A support agent that thinks, searches a ticket database, thinks again and searches once more can run long even though every request stayed inside its token limit. The reason is that the Claude API treats the whole tool loop as one assistant turn made of several requests, while the limit in question, `max_tokens`, is enforced request by request. Lowering that value restricts each request and still leaves the turn as a whole without a bound. The feature aimed at the complete turn is the task budget, which Claude receives as a target.